**An allowed site that redirects somewhere else**

Elena restricted her agent to one news domain, then watched a link there bounce the browser to a host she never approved.

In the Anthropic Python SDK's browser toolset, `url_policy` sees only the address the model asks for, not redirects, subresources or page-started navigations. The driver has to intercept requests itself. The toolset does not expose the policy, so Elena keeps a reference and calls it from her request handler.

```py
from anthropic.tools.browser import BetaAbstractBrowserToolset20260801, BetaURLContext

class MyBrowser(BetaAbstractBrowserToolset20260801):
    def __init__(self, backend, **options):
        super().__init__(**options)
        self.backend = backend
        self._policy = options.get("url_policy")

    def _request_allowed(self, url: str) -> bool:  # called by her request handler
        try:
            self._policy(BetaURLContext(), url)
        except Exception:
            return False  # abort the request
        return True
```

Any exception means aborting the request. An async policy refuses nothing unless she awaits it. A page-started navigation that she refuses is reported as a `BetaNavigationRefused()` state change.